A newly granted GitHub repository in Claude Tag is writable by Claude, because the initial level is **Read and write**. Repositories on a registered GitHub Enterprise host stay at that level permanently, as do those granted through the **Every repository in** option; neither can be made **Read-only**. For any other repository, the level is set under **Claude's access** in **Organization settings > Claude Tag**, and the person setting it must be an Owner or a Claude Tag admin.